No alert has ever left the server that hosts an event-ticketing company's refund-review agents. The mail provider requires a login. The developer stored the password during setup, but the account name never made it into the configuration.

Sign-in on a self-hosted Claude Managed Agents server takes a pair of settings. `mail.username` (environment variable `CMA_MAIL__USERNAME`, no default) is the name that the server signs in to the SMTP server with, and `mail.password` is its password. Both are set, or neither is. With only one, the server can't send risk detection emails about high-risk sessions and paused agents, and in some cases it also doesn't start.

On Docker Compose, the name goes in the settings file:

```yaml
mail:
  host: smtp.example.com
  from: cma-server@example.com
  recipients:
    - alerts@example.com
  username: mailer
```

The password is environment-only and stays in `.env`:

```text
CMA_MAIL__PASSWORD='your-password'
```

An SMTP server that needs no sign-in gets neither.